Vending machines at three train stations ran empty because a restock request never reached the operator's dispatch code. The logs show the agent asked for the dispatch tool, then carried on forecasting sales, and the handler that fires "when the agent pauses" stayed silent.

This is expected for a Claude Managed Agents session created with async tools (`async_tools={"type": "enabled"}`), the setting that lets the agent keep working while its calls run. Such a session keeps the status `running` for as long as anything other than the waiting call can continue. A call that needs the client's answer may therefore produce no `session.status_idle` event on the stream, and no `session.status_idled` webhook either.

The handler should key on the tool-use event. When `agent.custom_tool_use` arrives with `evaluated_permission` set to `allow`, the client starts the dispatch tool and sends its result, which it can do while the session is `running`.